One configuration file drives a circuit board review agent in two deployments: the Claude API and Claude Models on Google Cloud (Anthropic managed). In both, a quick model walks through the layout checks and pauses to get a plan from a more capable one. The shared file names Claude Mythos Preview, and the hardware team's developer wonders whether it can stay identical.

This setup is the advisor tool, a beta feature in which an executor model consults an advisor model mid-generation. Its model list differs by platform. The Claude API lists Claude Mythos Preview, but Claude Models on Google Cloud (Anthropic managed) does not. The Mythos models listed for the advisor tool there are Claude Mythos 5.2, Claude Mythos 5.1 and Claude Mythos 5, all through the Messages API. The developer gives the Google Cloud deployment its own model entry, chosen from that platform's list, and keeps the beta header `advisor-tool-2026-03-01`.